**Clearing a terms update notice in Claude Code**

After an update to the Consumer Terms and Privacy Policy, Claude Code may ask the user to act. Do whichever thing the notice specifies, which is either running `claude` or opening the link it provides. If an account is named in the text, the claude.ai sign-in must be for that account. The notice appears as `[ACTION REQUIRED] An update to our Consumer Terms and Privacy Policy has taken effect` or as `[ACTION REQUIRED] We've updated our Consumer Terms and Privacy Policy`.